Editor autocomplete offers nothing useful when the author of a crossword clue generator looks for a one-call way to let Claude Opus 5.6 choose its own reasoning depth. The Anthropic Go SDK has `ThinkingConfigParamOfEnabled` for fixed token budgets, so a matching `ThinkingConfigParamOfAdaptive` seems likely. That helper does not exist.

Adaptive thinking, the mode in which Claude decides when and how much to think, is configured with struct literals. Build the adaptive variant in a variable, then put its address in the union's `OfAdaptive` field:

```go
adaptive := anthropic.ThinkingConfigAdaptiveParam{Display: anthropic.ThinkingConfigAdaptiveDisplaySummarized}
params := anthropic.MessageNewParams{
    Model:     "claude-opus-5-6",
    MaxTokens: 16000,
    Thinking:  anthropic.ThinkingConfigParamUnion{OfAdaptive: &adaptive},
    Messages: []anthropic.MessageParam{
        anthropic.NewUserMessage(anthropic.NewTextBlock("Write a cryptic clue for LANTERN.")),
    },
}
```

The budget helper is no substitute here, since Claude Opus 5.6 answers it with a 400 error.